`-replace`, `replace_triggered_by`, and tainted resources are ways Terraform forces a replacement, and Terraform doesn't tell the Anthropic Terraform provider when it does so. If the target has `deletion_protection` on, which blocks destroying or replacing it, the apply fails even though the plan may have run without errors. The failure can come after damage: resources that depend on the protected one can be destroyed before the apply stops. Turn protection off before forcing the replacement.